**I'm new to this. Can Claude pull up a presentation or template I already have in Pitch, or can it only create fresh ones?**

It can retrieve existing material too. The Pitch plugin, which you add to Claude from the Claude marketplace, includes six tools for fetching presentations, templates and media. `get-presentation` and `get-presentation-slides` concern presentations. `list-templates`, `get-template` and `get-template-slides-html` concern templates. `get-media` concerns media. Pitch's listing also says the plugin lets you search your decks and reuse their content, so working from what you already have is part of what it describes.